# Briefing: Four Mistakes in Claude Code Plugin Skills

**Subject.** The skill-development skill in Anthropic's plugin-dev toolkit names four common mistakes to avoid when writing a skill, which is a `SKILL.md` instruction file plus optional bundled folders such as `references/` and `examples/`.

**1. Weak trigger description.** The frontmatter `description` helps determine when a skill is used. "Provides guidance for working with hooks." is the bad specimen: it is vague, offers no specific trigger phrases and is not third person. The corrected version begins `This skill should be used when the user asks to "create a hook", "add a PreToolUse hook", "validate tool use", or mentions hook events.` It is credited with third person, specific phrases and concrete scenarios.

**2. Too much in SKILL.md.** One oversized file bloats context when the skill loads, since its detailed content is always loaded along with it. Moving detail into `references/` means it is loaded only when needed.

**3. Second-person writing.** Second person is not to be used anywhere in a skill. "You need to validate the input." is rewritten as "Validate the input before processing.", and "You should start by reading the configuration file." as "Start by reading the configuration file."

**4. Missing resource references.** The skill warns that when `SKILL.md` never mentions `references/` or `examples/`, "Claude doesn't know references exist". The remedy is a closing list of paths with short descriptions:

```markdown
## Additional Resources

### Reference Files
- **`references/patterns.md`** - Detailed patterns
- **`references/advanced.md`** - Advanced techniques

### Examples
- **`examples/script.sh`** - Working example
```